**Quick curl to see which Claude models I can use?**

Send a GET request to the Claude API's List Models endpoint, `/v1/models`:

```bash
curl https://api.anthropic.com/v1/models \
    -H 'anthropic-version: 2026-10-21' \
    -H "Authorization: Bearer $ANTHROPIC_API_KEY"
```

The command sets two headers: `anthropic-version` with the value `2026-10-21`, and `Authorization` carrying your API key from the `ANTHROPIC_API_KEY` environment variable as a bearer token. The models come back in the `data` array, with more recently released ones first. This host is for the Claude API directly; Claude Platform on AWS and Google Cloud (Anthropic managed) use their own URLs and credentials.